The `Chat` context, Claude Code's main chat input area, has eleven default chords (keystroke sequences) on the `ctrl+x` prefix. Four of them depend on the Claude Code version:

```text
ctrl+x ctrl+k
ctrl+x ctrl+e
ctrl+x enter     v2.1.247 or later
ctrl+x ctrl+a    v2.1.260 or later
ctrl+x ctrl+s    v2.1.275 or later
ctrl+x tab       v2.1.260 or later
ctrl+x ctrl+=
ctrl+x ctrl+-
ctrl+x ctrl+_
ctrl+x =
ctrl+x -
```

Each line means Ctrl+X, a release, and then the second keystroke. All eleven must be set to `null` in a `Chat` block as part of freeing `ctrl+x` for a single-key binding.